**Q: I modeled Claude chat files as belonging to exactly one message in one chat. Then the Compliance API handed me arrays. Why?**

The one-to-one assumption doesn't hold. A single file can be referenced by multiple messages, and those messages can be in different chats. For that reason, the response of the Compliance API's Get file metadata endpoint (`GET /v1/compliance/apps/chats/files/{claude_file_id}`) uses an array of strings for both relationships. `claude_chat_ids` lists the chats the file is attached to, and `message_ids` lists the chat message IDs it is attached to.

A file used in only one place still comes back with arrays:

```json
"message_ids": ["claude_chat_msg_abc123"],
"claude_chat_ids": ["claude_chat_def456"]
```

Iterate over both lists rather than reading only the first entry.